**I learn best from working code. Which Claude Managed Agents TypeScript examples show approving tool calls and stopping a session?**

Two reference examples match. `tool-permissions.ts` covers the `user.tool_confirmation` round-trip, the exchange in which a tool-use event arrives with `evaluated_permission === 'ask'` and the client replies with `'allow'` or `'deny'`.

For stopping a session, read `interrupt.ts`. It works in three steps. The moment it sees a `span.model_request_start` event on the stream, it sends `user.interrupt`. It then drains the stream to idle, since an interrupted session keeps running until it reaches a safe boundary. Finally, it verifies the outcome by calling `sessions.retrieve()`.